Because Claude can make mistakes, Anthropic advises always reviewing a proposed security patch before applying it, and it stresses this especially for critical systems. A reviewer sees the vulnerability, an explanation of why it matters, and a suggested fix intended to keep the code's structure and style. No patch goes through without a human reviewing and approving it. These rules describe Claude Security, which scans codebases with Claude Mythos 5.1.